**`tool_reference` or `tool_definition`: picking one in a `tool_addition` block**

`tool_reference` points at a tool declared in `tools`, while `tool_definition` supplies the tool itself. In the Claude Messages API tool-changes beta (`inline-tools-2026-09-15`), the reference form suits anything known at the first request. Declare that tool up front, mark it `defer_loading: true` if it shouldn't be offered yet, and surface it later with a block like the one below. Keep the by-value form for tools that are unknown at the first request or that change afterward.

```json
{
  "type": "tool_addition",
  "tool": { "type": "tool_reference", "name": "get_weather" }
}
```